Some prompts call for general knowledge and others call for reading one exact document. A supported Claude model such as `claude-opus-5-6` separates the two when the Claude API gives it page retrieval. Asked "What are best practices for REST API design?", it replies directly, since no page is referenced. Given "Summarize this article: `<url>`", or a link that appeared in an earlier tool result and that the request points to, it retrieves the content. The tool it calls for that retrieval is web fetch, named `web_fetch` in the request's `tools`.